Which Claude API resource came from which file, and in which organization and workspace? One file answers both. It has an `origin` object with `base_url`, `organization_id`, and `workspace_id`, plus a `resources` map whose keys are paths like `./agents/summarizer.md` and whose entries carry fields such as `kind`, `id`, `version`, `hash`, and `stamp`. This is the lockfile, `claude-lock.json`. It appears in the current directory on the first `ant apply` (CLI 1.30.0 or newer), which is the reason to start that run at the repository root.